Priya runs developer tooling at a studio that sells a Claude-driven dialogue generator to game makers. She has admin rights over the account her colleagues use, but none over the one that handles game makers' requests. Clients already have extra safeguards, so she assumes she can switch them on for her team alone.

She can't complete the first step herself. Enterprise Frontier Safeguards (EFS), in beta on Claude Platform, reaches a staff-use "internal organization" through a link to the organization that carries customers' traffic. Whoever makes the link must be an admin of that customer-traffic organization and of every organization linked to it. Customers already having EFS doesn't waive this.

Priya asks a person who is an admin of both organizations to link hers. Once that is done, she can set up EFS herself in the Claude Console.